Stage two has finished, and its numbers are waiting. Before looking at them, whoever is tuning a Claude API workload for speed writes stage one's results into the report file. The same discipline applied at the start, when the plan and the decision rules went into that file ahead of any comparison. A measured latency search on an eval keeps this fixed order so that a rule is never selected with its outcome already known.